**Migration check: requests that relied on silence to avoid thinking**

On Claude Opus 4.8 and Claude Opus 4.7, saying nothing about thinking was enough to get none. That assumption fails on Claude Opus 5, where thinking is on by default in the Claude API. Before moving traffic over, look for request bodies that hold no thinking configuration at all, since each of them will be handled by Opus 5 in adaptive mode, just as though it contained `"thinking": {"type": "adaptive"}`.